**Deploy command for a Cloud Run service that will federate to the Claude API?**

Pass a dedicated, user-managed service account at deploy time:

```bash
gcloud run deploy my-service \
  --service-account inference-worker@my-project.iam.gserviceaccount.com
```

That completes the Google-side preparation for Workload Identity Federation (WIF). Google automatically issues identity tokens to any workload that has a service account attached, so Cloud Run has no further setting to enable. Cloud Functions, App Engine and Compute Engine (GCE) follow the same principle: attach the right account to the service or instance. Avoid the Compute Engine default service account here.

GKE is the exception, since it also needs Workload Identity enabled and a Kubernetes service account annotation. After deploying, you still have to configure the federation issuer, service account and federation rule with Anthropic.